`"authorization"` is the `extra_headers:` entry that governs a request's API key in the Claude API Ruby SDK for API version `2026-10-21`. Set to `nil`, it keeps the key off the request. Set to `"Bearer #{other_key}"`, it sends a different key with that request. The `"x-api-key"` entry is the wrong target for both tasks, and `nil` there no longer removes the key.

```ruby
extra_headers: {"authorization" => nil}

extra_headers: {"authorization" => "Bearer #{other_key}"}
```